scANVI, the scvi-tools model that is set up with cell type labels, uses cell type annotations in `adata.obs["labels"]`, according to the data preparation reference of the scvi-tools skill in Anthropic's Bio-Research plugin. That column belongs to the cell metadata of the AnnData object `adata`. Its values can include "Unknown" for cells that are unlabeled.

```python
adata.obs["labels"]  # cell type annotations, can include "Unknown"
```